Querying hiring analytics, pulling applications, rediscovering past talent and taking bulk actions are recruiting jobs that can be requested from Claude in natural language, according to one Claude marketplace listing. That listing belongs to Gem, and it credits these four abilities to the Gem MCP, the connection that brings a user's Gem recruiting data into Claude.